**New to the Compliance API here. Some Activity Feed entries have `organization_id: null`. Is my data corrupted?**

Your data is fine. A `null` value in `organization_id` marks an event that is not tied to an organization. Account-level activities are such events: they belong to a member's account rather than to any single organization. Examples include `account_deleted` and `trusted_device_enrolled`.

The Activity Feed records these only for members whose email address is on a domain that your parent organization has verified. That condition explains why you may see them for some members and not for others. Write your parser so that it accepts either a string or `null` in `organization_id`.